Money spread over banks, cards, cash, crypto wallets and exchanges, with outgoing invoices and incoming bills on top, is the situation that one bookkeeping service says it keeps the books for, on behalf of individuals and small businesses. The service is called Orla, and its address is orla.finance. Linking it to Claude does not call for a paid plan, because a free Orla account suffices.